The business-pulse skill is one of the skills in Anthropic's Small Business plugin, which lives in the anthropics/knowledge-work-plugins repository on GitHub. It produces a report for a business owner, called the pulse. A reference file titled "More sources" extends the skill with two further inputs, Shopify and the accounting ledger. Adding them does not make either one a requirement. In the file's words, "The pulse still builds from whatever is connected and degrades gracefully."